**A bad signature is something to report**

A customer-support chatbot company runs a verification script that catches every exception, writes a warning and exits cleanly. One morning the warning says a signature did not match.

The script was checking a checkpoint from the organization's Access Transparency transparency log, a beta feature read through the Compliance API. A checkpoint is a short signed statement that commits to all log entries so far. A valid signature from a key in Anthropic's published fingerprints table is what proves the checkpoint came from Anthropic's transparency log service.

When a checkpoint does not pass the signature check, the result counts as a verification failure. The script should record it as one instead of swallowing it. The team then reports it to the organization's Anthropic account representative, or to Anthropic support at https://support.claude.com.